**How to chart Claude cost hour by hour**

Time buckets aren't limited to token counts. In Claude Platform's Usage and Cost Analytics API (beta), the cost endpoint accepts every time bucket, filter, and dimension that the usage endpoint does, and it adds `cost_type` and `token_type` outside the five-dimension limit.

**1. Request an hourly series, oldest first.** Send your admin credential, an `anthropic-version` header, and the beta header.

```http
GET /v1/organizations/analytics/cost?starting_at=2026-09-01T10:00:00Z&ending_at=2026-09-01T16:00:00Z&time_bucket_width=1h&order_by=time&order=asc
anthropic-beta: analytics-usage-cost-2026-08-24
```

**2. Always supply `ending_at`.** It's optional on an unbucketed query, but it becomes required as soon as `time_bucket_width` has a value.

**3. Pick boundaries on purpose.** The API rounds the start and the end down to a UTC bucket boundary. Sending `2026-09-01T10:43:00Z` and `2026-09-01T15:43:00Z` with hourly buckets yields 10:00 to 15:00 UTC, which begins earlier and ends earlier than requested. The request above ends at 16:00 so that the 15:00 hour is included. Removing the bucket doesn't avoid the effect, because unbucketed ranges round down to the hour.

**4. Convert the values before plotting.** `cost.amount` and `cost.list_amount` are strings that count cents to six decimal places. A chart fed `"41280.000000"` unchanged would show a number 100 times the true $412.80, and `"51600.000000"` means $516.00. Label the axis in US dollars, as `currency` is `"USD"` on every row.

**5. Narrow the window for finer detail.** `time_bucket_width=1m` gives per-minute rows, but such a request may cover 24 hours at most, in place of the usual 31 days.